Details about a target company, written in plain language, need to become structured Apollo filters before a search can run. The correspondence is:

- Industry/vertical keywords → `q_organization_keyword_tags`
- Employee count ranges → `organization_num_employees_ranges`
- Company locations → `organization_locations`
- Specific domains → `q_organization_domains_list`

These company filters are drawn from the ideal customer profile (ICP) description by the prospect skill, `/apollo:prospect`, of the Apollo plugin for Claude Code and Cowork.